Hiro removed a contractor group when a project ended. Later he notices that the group's Claude Code configuration still holds a place in the ordering of groups, and he worries that it might still be affecting someone on staff.

In the Claude Code Managed Settings API (in beta, for Claude Enterprise organizations only), this is expected. A deleted RBAC Group's settings stay in `rbac_group_order`, the order of groups, but they match no member. The leftover entry therefore applies to nobody.

Hiro can confirm the state with Get RBAC Group Claude Code Managed Settings, `GET /v1/organizations/claude_code/managed_settings/rbac_groups/{rbac_group_id}`. In the response, `rbac_group_status` has the `type` `deleted` when the group is no longer one of the organization's RBAC Groups. The request needs the header `anthropic-beta: ce-claude-code-managed-settings-2026-10-06` and an organization-level Admin API key with the `read:claude_code_managed_settings` scope.